Sensitive information does not belong in messages to Anthropic's AI support bot when an admin seeks help with Claude for Government. The warning comes from where the support page is hosted, which is outside the FedRAMP boundary of Claude for Government. The page in question is the Claude Help Center article titled "How to get support for Claude for Government".